The MCP Governance Working Group stewards the Model Context Protocol project's content under `docs/community/` that covers governance, contributor-ladder, sep-guidelines, working-interest-groups, communication, antitrust, and project policies. It handles two kinds of change differently. Editorial revisions land autonomously. Substantive revisions begin with Working Group consensus and then follow the route that the group's charter sets under Authority & Decision Rights. For pages owned outside the group, and for group charter pages gated to Core Maintainers, it only proposes changes.